Tomás is the only engineer at a three-person startup building a study app for language learners. He wants to add AI-generated practice sentences using Anthropic's Claude models, and he has been dreading the thought of provisioning servers and keeping them running on top of everything else he does.

With Amazon Bedrock he doesn't have to. Amazon Bedrock is serverless, so users don't manage any infrastructure. It is also a fully managed service, offering foundation models from leading AI companies like Anthropic through a single API. Tomás can call Claude models through the Amazon Bedrock API from his app, experiment with them, and evaluate them for his practice-sentence feature, with no servers for the model to set up or maintain on his side.